A busy in-house lawyer has run several first-pass reviews and finds the same notice heading each one. He asks a colleague why it always opens the memo in the same firm wording.

The infringement-triage skill in the ip-legal plugin of Anthropic's claude-for-legal repository calls this notice the loudest guardrail in the plugin: "This is a triage, not a finding of infringement or non-infringement." It tells Claude to say this at the top of every output, not to drop it and not to soften it.

The skill's reasoning is that infringement analysis is fact-intensive and legally complex. A conclusion that something does or does not infringe is a legal opinion. It requires an attorney's judgment on the facts, the claim or right scope, the relevant jurisdiction's law and the likely defenses. The triage only identifies factors and flags those that matter most.